When Claude heads in the wrong direction mid-turn in Claude Code, you can halt the response or tool call without losing what it has already done by pressing `Esc`. Claude Code then sends whatever messages were waiting in the queue. Check what has focus first, because the same press may not interrupt. Declining a permission prompt as though you chose **No** with no comment, dismissing an open dialog, and deselecting a footer item such as a subagent panel row are all jobs that `Esc` performs when those elements are active.